# How to Write a Re-ranking Prompt for Claude

A re-ranking prompt asks Claude to reorder search results that a hybrid search (a vector index plus a BM25 index) has already found and merged. These steps follow the technique from the Claude Academy course "Claude with Amazon Bedrock".

**1. Keep the job clear and specific.** Give Claude two inputs, the user's question and all the documents that seem relevant. Then ask for one simple task: return the most relevant documents in order of decreasing relevance.

**2. Lay out the prompt.** Open with a sentence that states the task, put the question in `<user_question>` tags, wrap each candidate in a `<document>` tag inside `<documents>` tags, and close with the instruction. A typical prompt looks like this:

```
You are tasked with finding the documents most relevant to a user's question.

<user_question>
What happened with INC-2023-Q4-011?
</user_question>

Here are documents that may be relevant:
<documents>
<document>Section 10...</document>
<document>Section 2...</document>
<document>Section 7...</document>
<document>Section 6...</document>
</documents>

Return the 3 most relevant docs, in order of decreasing relevance.
```

Here four candidates go in, and the final line asks for the three most relevant.

**3. Decide what Claude sends back.** Do not ask for the full text chunks. That choice is inefficient, since your application would sit waiting while Claude copies large amounts of text that you already have. Assign each text chunk a unique ID ahead of time, include the IDs with the documents, and ask Claude to return only those IDs in the correct order.